"Report content" is the menu item for reporting a Claude-made home screen widget in Claude for Android. Open the widget's page, tap the menu at the top, then tap "Report content." The page opens when you tap the widget outside its buttons or tap it in Artifacts. Widgets made by Claude are in beta on the Pro, Max, and Ultra plans.